A freelance consultant building a chat agent for a small homeware store notices that her prototype ends with "Your return is set up" and nothing else. She wants to know what the closing message should contain.

The support desk example in Anthropic's GitHub repository anthropics/single-agent-loop-kit, set at the made-up company Tamberwick Home, names two things. Its `returns` skill, a file of instructions for the agent, ends with this line: "Once the return exists, give the customer the RMA id and the label link."

The timing is part of the instruction. The agent starts the return with the `start_return` tool, which refuses orders that do not qualify, so the handover applies only after the return has been created. Following that pattern, her agent's final message would include both the RMA id for the return and the link to the label.